`uitoolkit.joinSession(container, config)` and `uitoolkit.closeSession(container)` are the two core methods of the Zoom Video SDK UI Toolkit, according to the Zoom plugin's `ui-toolkit/web` skill. The same skill lists four event listener methods, each taking a callback: `onSessionJoined` and `onSessionClosed`, matched by `offSessionJoined` and `offSessionClosed`. In the skill's examples, `container` is the page element that holds the session.

```javascript
uitoolkit.joinSession(container, config);
uitoolkit.closeSession(container);

uitoolkit.onSessionJoined(callback);
uitoolkit.onSessionClosed(callback);
uitoolkit.offSessionJoined(callback);
uitoolkit.offSessionClosed(callback);
```